`BrowserStateChange` is a union of four types in the Claude Messages API. One member, `BrowserStateChangeTabOpened`, is named for a tab opening. The remaining three are named for downloads: `BrowserStateChangeDownloadStarted`, `BrowserStateChangeDownloadCompleted` and `BrowserStateChangeDownloadFailed`. Any value of the union is one of these four, as its definition in the Messages API reference shows.

```
BrowserStateChange = BrowserStateChangeTabOpened or BrowserStateChangeDownloadStarted or BrowserStateChangeDownloadCompleted or BrowserStateChangeDownloadFailed
```